**Q: What on a supplier-caused flag in the claude-for-manufacturing plugin makes the sourcing side treat it as more urgent?**

The contract points to two values in its worked example:

```yaml
recurrence: recurrence_prior_capa_failed
escape_occurred: true
```

The first marks a recurrence after a closed CAPA (corrective and preventive action), which the contract describes as a materially more serious finding than a first occurrence. The second marks an escape, meaning that nonconforming parts reached a customer, so a customer already has parts. Both values change the urgency with which `supplier-quote-request`, the skill that consumes the flag from `root-cause-capa`, acts on it.